**Q: I'm just a regular user on our company's Claude plan, not an admin. Can I invite a coworker myself?**

Yes, if your organization has member-to-member invites turned on. This feature of Claude Team and Enterprise plans lets any member invite a teammate by email. Open the account selector in Claude, start the invite flow, enter your coworker's address and submit it.

The address has to match one of your organization's allowed domains, the same restriction as other ways of joining. Depending on the organization's new member approval setting, an admin may need to approve the invite before it is sent. Your coworker will join with the default member role and be placed in the lowest available seat tier.